Removing records from the Drata platform through Claude is handled by four tools in the Drata plugin. Evidence is deleted with `Drata_deleteEvidence` and an evidence artifact with `Drata_deleteEvidenceArtifact`, while risks use `Drata_deleteRisk` and vendors use `Drata_deleteVendor`. The Claude marketplace listing shows no delete tool for controls, even though it includes `Drata_createControl`.